A product manager at a telehealth company has hired an outside engineering firm to build an AI assistant, and she wants to know what she can prepare so the first weeks don't vanish into interviews and workshops. Wondr Health's experience offers a list. Wondr, a digital health company with a behavior-based weight management program, built Wonda, its AI coach powered by Claude, with the AI-native engineering firm Blank Metal. Wondr arrived with four things already written: user personas, program content, escalation guidelines, and a personality document. According to the Wondr Health case study, that preparation compressed weeks of discovery into days and accelerated the build. The manager's equivalent homework is to describe who will use the assistant, gather the content it must draw on, define when it hands off to a person, and set down how it should sound.